Ravi, a data engineer, signed his scheduled job's account in to the organization with `claude auth login`, but Claude Code still refuses the job's prompts with `You are not signed in to Google Cloud`.

His organization uses in-app sign-in, in which Claude Code signs developers in to the cloud provider through Google, Workforce Identity, or Entra ID. A scheduled or CI job's account needs that second sign-in too. Ravi opens Claude Code in the job's account and runs `/login`.

Timing determines whether he has to repeat it. If `claude auth login` signs the same Claude account in to the organization again before the organization sign-in ends, the in-app sign-in stays. If the organization sign-in has already ended, he runs `/login` again.